**Setting how hard Claude works per inference call in Terraform**

Five levels determine how much work Claude puts into each inference call for a Managed Agents agent defined with the Anthropic Terraform provider: `low`, `medium`, `high`, `xhigh` and `max`. A level is a nested block, as in `effort = { high = {} }`. A new agent created without a level gets the default for its model. An existing agent updated without one keeps its stored level, except when the model `id` changes. The field is `effort`, inside the `model` block of `anthropic_beta_agent`.